To keep requests small, the developer of a home-renovation estimator tidies up as a chat goes along. She drops the paint calculator from the list of tools once painting is settled, and she shortens the customer's earlier messages. Partway through some chats, the Claude API answers with a 400 error.

The edits are a likely cause. After a Messages API request is sent, its `system` (the system prompt), its `tools` and its messages should stay unchanged for the rest of the conversation. Otherwise, sending `thinking` blocks from earlier responses back to a model with preserved thinking can return a 400 error.

The fix is to stop rewriting what was already sent. The paint calculator stays in `tools`, the earlier messages keep their original wording, and each turn only adds the response's `content` array as an `assistant` message, followed by the new `user` message.